Marta runs a twelve-person branding studio and spends much of her day in chat with Claude drafting proposals. Her project plans, hours and bills live in a separate work-management system, and she wonders whether she can handle them from the same conversation. If that system is Productive, the Claude marketplace has a connector for it at claude.com/marketplace/plugins/productive-io. A connector links Claude to an outside service, and this one is listed for running projects, tasks, time tracking, budgets and invoicing in a Productive workspace straight from chat. Marta opens the listing, uses its "Add to Claude" link, and connects with her own Productive login, since each user of the connector signs in individually.